# Troubleshooting: `modelPicker` rows look wrong in Claude Code's `/model` picker

`modelPicker` (Claude Code v2.1.242 or later) defines custom rows for the `/model` picker.

**None of my rows appear.** Check which file holds the key. Project settings (`.claude/settings.json`) and local settings (`.claude/settings.local.json`) are ignored so that a cloned repository can't relabel the picker. Only managed settings, `--settings` and user settings count. The picker also falls back to the built-in lineup, filtered by the allowlist as usual, when no row survives Claude Code's checks.

**I see a different list from the one I wrote.** The highest of the three accepted sources that sets the key supplies everything; lineups from two sources are never combined.

**One row is missing.** There are several possible causes:
- Claude Code can't serve the model, for example because it is retired or your organization has no access.
- The row can't be parsed, so it is dropped while the others stay.
- `replaceBuiltInOptions` is `false` and the built-in lineup already covers that model.
- An `availableModels` allowlist excludes it. Before adding it there, note that a specific model ID narrows its family's wildcard entry.

**A row is gray and sits at the bottom.** It can't be selected yet, and the picker shows why.

**Built-in, gateway-discovered or custom models vanished.** `replaceBuiltInOptions: true` hides them, along with rows added for `availableModels` entries and `ANTHROPIC_CUSTOM_MODEL_OPTION`. Your rows, **Default** and the session's current model remain.

**A model newer than my Claude Code version is treated as unknown.** Add `behavesAs` to the row (v2.1.257 or later) with the ID of a model your version knows, such as `claude-opus-4-8`. Claude Code applies that model's capabilities and effort defaults, while the label and the ID sent in requests stay unchanged.